**What goes in the "scope" part of an MCP group charter? Is it just a list of what we work on?**

It is more than that. SEP-2149, the MCP Group Governance and Charter Template, is a Final process proposal created 2025-01-15, and it splits the Scope section into three parts. In Scope enumerates the group's responsibilities. Out of Scope states explicitly what is not within the group's purview, which exists to prevent mission creep. Related Groups lists the other Working Groups (WGs) or Interest Groups (IGs) whose work intersects with yours and describes the nature of each overlap. Both group types fill in all three parts, although the In Scope list looks different for a WG than for an IG.